A Claude API cost report documents where its numbers came from in three ways. It lists the Anthropic pages that were fetched, such as Pricing and Cost Optimization, together with when each fetch happened, so a reader can see that it took place. It places a citation of the fetched page beside every figure drawn from that page. And when a fetch did not succeed, the report says so plainly. A per-model rate, for example, appears with the Pricing page cited next to it.